**`allowed-tools` and bash execution**

`allowed-tools` is the YAML frontmatter field in which a Claude Code slash command declares the tools it needs. According to the examples in plugin-dev's command-development skill, a plugin command that runs bash with the field missing will fail for lack of Bash permission:

```markdown
# Missing allowed-tools
!`bash script.sh`  # Will fail without Bash permission
```

The fix is to declare the tool in the frontmatter:

```markdown
---
allowed-tools: Bash(*)
---
!`bash ${CLAUDE_PLUGIN_ROOT}/scripts/script.sh`
```